Five to seven emails spread over 14 to 21 days is the suggested size for an onboarding series. In order, the themes are: welcome and set expectations; quick win to demonstrate value; core feature deep dive; advanced feature or integration; social proof and community; check-in and feedback request; upgrade prompt or next steps. This outline is the onboarding template, an adaptable starting framework in the email-sequence skill of Anthropic's Marketing plugin (anthropics/knowledge-work-plugins).